To rescue only the riskiest requests, the author of a pest-control scheduling assistant attached a backup-model hook to individual calls. The Go client uses a `bedrock.With...` option and Claude Fable 5.2 (`claude-fable-5-2`). Declined requests still end without an answer, and nothing reports a problem.

The hook is the Claude Go SDK's client-side refusal fallback, a middleware in `lib/betafallback` meant for platforms other than the Claude API and Claude Models on Google Cloud (Anthropic managed). Its placement matters. When the client uses a `bedrock.With...` or `vertex.With...` option, the middleware must be passed to `anthropic.NewClient` before that option. Placed after it, or on a single call, it silently does nothing.

The outline below shows the order, with arguments elided:

```go
client := anthropic.NewClient(
    option.WithMiddleware(betafallback.BetaRefusalFallbackMiddleware(...)),
    // the bedrock.With... or vertex.With... option follows here
)
```